An amateur astronomer asks an observatory's agent to stack a night of telescope images, then types, "Also, when does Saturn rise tomorrow?" The agent, built on Claude Managed Agents, is occupied with the stacking tool call. The developer has considered opening a second session just to field side questions.

Async tools address this within one session. Launched in beta for Claude Managed Agents on December 9, 2026, they let an agent keep working and respond to messages while its tool calls were still running. The Saturn question can be answered while the stacking continues.

The developer enables them at session creation by setting `async_tools` to `{"type": "enabled"}`. One warning came with the beta: turning them on changes how the client answers tool calls. The observatory's code that replies to tool calls has to be checked against the async behavior before the setting is used.